# Design note: handling responses from Claude Tag's Get Bundle Target

This note sets out how a client of the Claude API should treat the outcomes of Get Bundle Target, the beta Claude Tag method that retrieves a single Bundle Target through `GET /v1/organizations/claude_tag/bundles/{bundle_id}/targets/{target_id}`.

**Success has two shapes.** A Bundle Target ties one Bundle to one destination, which is a Slack channel or a Slack workspace. The returned `BetaClaudeTagBundleTarget` mirrors that split: it is a `BetaClaudeTagSlackChannelBundleTarget` in one case and a `BetaClaudeTagSlackWorkspaceBundleTarget` in the other. The client needs a branch for each. An example 200 body for the channel case has four fields:

```json
{
  "id": "id",
  "created_at": "2019-12-27T18:11:19.117Z",
  "slack_channel_id": "slack_channel_id",
  "type": "slack_channel"
}
```

**The set of shapes is open.** More types of target can be added. The client should therefore keep a fallback branch instead of assuming that anything other than a channel must be a workspace.

**A 404 has more than one meaning.** It is returned for a Bundle Target that was detached, and also for a `target_id` that identifies another Bundle's Bundle Target. Code that reports every 404 as "detached" would mislabel a mismatched pair of identifiers.

**A 403 has four specific codes.** They are `organization_level_scoped_api_key_required`, `compliance_configuration_restricted`, `claude_tag_writes_not_enabled` and `api_key_scope_missing`. The client should surface the code along with the status.

**Other failures remain possible.** The general HTTP errors can come back from any method, including this one, so a default error path is needed too.